**I have a Managed Agents deployment running every 10 minutes and another running daily. How far can each one drift from its listed fire time?**

Scheduled deployments in Claude Managed Agents (beta) add jitter to execution to distribute load. The delay can reach 15% of the interval between runs, with a floor of 5 seconds and a cap of 9 minutes. For your 10-minute schedule, that works out to as much as 90 seconds. For the daily schedule, the 9-minute cap applies, and an hourly deployment can also fire up to 9 minutes late.

The `schedule.upcoming_runs_at` field on the deployment lists the exact configured times, with no jitter included. Don't set a downstream deadline that assumes a run starts at the listed timestamp.